**Glossary: input and output terms in the `ant` CLI**

These entries cover how Anthropic's `ant` command-line tool for the Claude API receives a request and prints a response.

**Scalar flag.** A flag whose value maps directly onto one simple field, as in `--name "Research Agent"`.

**Structured flag.** A flag for a nested field. Its value may be strict JSON or relaxed YAML.

**Relaxed YAML.** YAML with unquoted keys, such as `--model '{id: claude-opus-5-6}'`.

**Repeatable flag.** A flag that builds an array, one element per occurrence. `--tool`, `--event` and `--message` work this way.

**Stdin body.** A complete request in JSON or YAML, read from standard input. Three shell forms deliver it reliably, because in each the data is ready at the moment `ant` starts: the heredoc, the `< file` redirect and the here-string.

**Here-string.** The form `<<<"$body"`, which passes a variable's contents on stdin. It is available in bash and zsh.

**`--transform`.** A flag whose value is a GJSON path, an expression that selects parts of the response. List endpoints apply it to every item separately, not to the envelope that wraps the items; `--format raw` is the exception and applies it to the whole page. For example, this prints three fields for each agent (a beta resource):

```sh
ant beta:agents list --transform '{id,name,model}' --format jsonl
```

**`-r`, `--raw-output`.** A flag that prints a string result without its quotes, in the manner of `jq`. Combined with `--transform`, it produces a bare value that a shell variable can hold:

```sh
AGENT_ID=$(ant beta:agents create --name "My Agent" --model '{id: claude-sonnet-5-6}' \
  --transform id -r)
```